# Decision guide: choosing an identifier for an access_policies rule

In the Claude Office add-in's `access_policies` setting, an identifier selects the documents that a statement covers. It has one type and exactly one operator. The access-policies command of the claude-for-msft-365-install plugin (anthropics/financial-services) sets these limits:

| Type | Operators |
|---|---|
| `mip_label_guid` | `equals` (case-insensitive) and `exists` only |
| `mip_label_name` | String matches by `equals`, `startsWith` and `endsWith`; the sole type that takes `endsWith` |
| `file_path` | `equals` and `startsWith` only |

**Targeting one Microsoft Purview sensitivity label?** Use `mip_label_guid` with `equals`. The command recommends GUIDs over names.

**Targeting a whole parent group?** List the GUID of each sublabel, because a document carries its sublabel's GUID and the parent's is absent from the file. To reach sublabels added later, where the file carries the label's name, add a prefix on the "Parent - Sublabel" display name that Office writes:

```json
{ "type": "mip_label_name", "startsWith": "Confidential - " }
```

Leaving out the ` - ` would let a sibling label like "Confidentiality Waiver" match too.

**Considering a name for anything else?** The command reserves names for the parent-group case. Name comparison is character for character, sensitive to case and whitespace, against the text the labeling client wrote in that user's locale. Renaming the label breaks the match.

**Wanting only classified documents to pass?** Test for presence. With `exists`, `true` means any label and `false` means unlabeled, so a rule refusing unlabeled files uses:

```json
{ "type": "mip_label_guid", "exists": false }
```

Applied to `uploaded_file`, that identifier also matches images, CSV and plain text, which cannot be labeled, so screenshots are turned away.